Turning the Security posture page off, or back on, can happen without a matching activity, because the Activity Feed of Anthropic's Compliance API does not record every such toggle. Silence in the feed says nothing certain about whether the page was switched. Anyone ingesting Security posture events into a security information and event management (SIEM) system should not count on a detection rule to spot it.